**Q: One of our heaviest chat users seems to have vanished from the `chat` rows in our Claude Enterprise per-user usage report, and there's a `chat_cowork_unified` row I don't recognize. Are the two related?**

They probably are. In the legacy `GET /v1/organizations/analytics/user_usage_report` endpoint, the product value `chat_cowork_unified` stands for Chat and Cowork unified, meaning Cowork's features inside claude.ai chat. When a member has it turned on, their chat and Cowork usage is reported under that value instead of `chat` or `cowork`. A query that counts only `chat` will therefore miss that member's chat usage. As a filter value, `chat_cowork_unified` is accepted only where Chat and Cowork unified is available. The endpoint requires a Claude Enterprise plan and an API key with the `read:analytics` scope.